**Troubleshooting: missing numbers and missing variants in a claude-api eval report**

These entries cover `report.html`, the report that the claude-api skill's `/claude-api build-eval` workflow builds from `.claude/hillclimb/<flow>/`. The runner is the script that executes the app on each input and writes the results. All symptoms below refer to the full viewer, produced by `build-report.mjs`.

*The header says "1 variant", but baseline and one more variant were run.* The builder recognizes only directories called `baseline` or `v<N>`. Any other name is skipped silently, with no warning. Rename the directory to fit the pattern, then rebuild.

*Metric columns in the Eval table contain dashes.* Open one passing case and one failing case. Each declared metric column ought to hold a number. Dashes indicate that the runner's `grade` output is not a dict of the form `{metric_id: number}`. Change the output to that shape.

*A perf column reads `$0.000` or `0` all the way down.* Perf columns should carry non-trivial values. A column of zeros means the runner never emitted that field, so the repair is to make it write the field.

*A variant's diff drawer is empty.* When the report has more than one variant, clicking a non-baseline row in the Summary table opens a drawer that should present a diff and a rationale. Nothing appears there if that variant lacks its `change.md` / `change.patch` files.

After any repair, rebuild with the full builder, where `<base directory>` is the "Base directory for this skill" shown at load time:

```bash
node "<base directory>/shared/evals/report/build-report.mjs" .claude/hillclimb/<flow>/
```